**Once I break my BigQuery Agent Skill into several files, what's left in `SKILL.md`, and how does Claude know which file to open?**

`SKILL.md` becomes the overview and navigation page. Inside a `bigquery-skill/` directory, put it next to a `reference/` folder that holds one file per domain: `finance.md`, `sales.md`, `product.md` and `marketing.md`. Each link in `SKILL.md` comes with a few words on what the target file covers:

```markdown
# BigQuery Data Analysis

## Available datasets

**Finance**: Revenue, ARR, billing → See [reference/finance.md](reference/finance.md)
**Sales**: Opportunities, pipeline, accounts → See [reference/sales.md](reference/sales.md)
**Product**: API usage, features, adoption → See [reference/product.md](reference/product.md)
**Marketing**: Campaigns, attribution, email → See [reference/marketing.md](reference/marketing.md)
```

With this domain-specific organization, a billing question matches the Finance line and a campaign question matches the Marketing line, so Claude avoids loading the unrelated datasets.